The `citations` object in a web fetch tool definition switches on passage-level citing for documents that Claude fetches through the Messages API:

```json
{"type": "web_fetch_20250910", "name": "web_fetch", "citations": {"enabled": true}}
```

Citations are optional for web fetch and disabled by default, so Claude can cite specific passages only with this setting in place. The web search tool differs, as its citations are always enabled. In Claude Managed Agents, web fetch comes without the `citations` parameter.